**New artifacts are private until shared**

Only you can see a page that Claude Code has just published to claude.ai. That holds for an artifact, as these interactive pages are called, created in your own session and for one created by a cloud scheduled task. When you want someone else to view it, load the page in your browser and look in its header for the **Share** control. Pro, Max, Ultra, Team, and Enterprise plans have artifacts.